Which model did Anthropic rank as its most intelligent on June 20, 2024? The Claude Platform release note for that day answered with the words "our most intelligent model yet," attached to a model that had just become available through Amazon Bedrock, Vertex AI, and the Claude API. That model was Claude Sonnet 3.5, and the claim belongs to the date on which Anthropic made it.